Control flow statements such as `for`, `break` and `if`/`else` can govern tool calls in programmatic tool calling, the Claude API feature where Claude's Python code calls your tools from a code execution container (`code_execution_20260120` or later). A loop can quit at its first success and skip the checks that remain:

```python
endpoints = ["us-east", "eu-west", "apac"]
for endpoint in endpoints:
    status = await check_health({"endpoint": endpoint})
    if status == "healthy":
        print(f"Found healthy endpoint: {endpoint}")
        break
```

A branch can likewise choose the next tool, calling `read_full_file` when a file's size is below 10000 and `read_file_summary` otherwise.